A robotics researcher running long desktop tasks needed to cap screenshot history without throwing away the prompt cache on every turn. She asked how both goals could hold at once.

Anthropic's computer-use-best-practices quickstart, in the claude-quickstarts repository, handles it with its default strategy, implemented in `computer_use/formatters.py`:

```python
cfg.image_prune_strategy = "interval"
```

Rather than holding the number of kept images fixed, it lets the count step upward from `cfg.image_prune_min` to `cfg.image_prune_min + cfg.image_prune_interval - 1`, and then drop back. With the defaults of 3 and 40, that range is 3 to 42.

During those `cfg.image_prune_interval` consecutive turns, the same old images map to the same placeholder text. The request prefix stays identical, so the cache keeps hitting. She pays for one cache write every `cfg.image_prune_interval` turns instead of one on each turn.